**Are domain lists the only knobs on the Claude Managed Agents web tools, or can I tune geography and page size too?**

Each tool has an extra setting for that. On the `web_search` entry of the agent toolset, `user_location` localizes the search results. On the `web_fetch` entry, `max_content_tokens` caps how much fetched page content is included in the context, and it must be a positive integer. In Python, the two `configs` entries look like this:

```python
"configs": [
    {
        "name": "web_search",
        "user_location": {
            "type": "approximate",
            "country": "US",
            "timezone": "America/Los_Angeles",
        },
    },
    {"name": "web_fetch", "max_content_tokens": 50_000},
]
```

Keep each setting on its own tool: location is for search and the token cap is for fetch. Either one can sit alongside `allowed_domains` or `blocked_domains` in the same entry.